**Decision guide: plugin marketplaces or plugins in the Anthropic TypeScript SDK**

An organization's plugin marketplaces and its plugins are separate beta resources in the Anthropic TypeScript SDK. Marketplaces live at `client.beta.organization.pluginMarketplaces`, and plugins live at `client.beta.organization.plugins`. The notation `{ ...params }` means the request's parameters object.

**You want to validate a marketplace.** Two methods exist, one named for an archive and one named for a repository. Choose `pluginMarketplaces.validateArchive({ ...params })` for POST /v1/organizations/plugin_marketplaces/validate_archive, or `pluginMarketplaces.validateRepository({ ...params })` for POST /v1/organizations/plugin_marketplaces/validate_repository. Neither takes a marketplace ID as a positional argument, and either one returns a `BetaPluginMarketplaceValidationReport`.

**You want to see which marketplaces there are.** Use `pluginMarketplaces.list({ ...params })`. It sends GET /v1/organizations/plugin_marketplaces and returns a `BetaPluginMarketplacesPageCursor`.

**You have a marketplace ID.** Read that marketplace with `pluginMarketplaces.retrieve(marketplaceID, { ...params })`, a GET, or change it with `pluginMarketplaces.update(marketplaceID, { ...params })`, a POST. The path for both is /v1/organizations/plugin_marketplaces/{marketplace_id}, and both return a `BetaPluginMarketplace`.

**You want the plugins rather than the marketplaces.** Switch resources and call `plugins.list({ ...params })`, which sends GET /v1/organizations/plugins and returns a `BetaPluginsPageCursor`.

**You want to delete a plugin.** That job belongs to `plugins.delete(pluginID, { ...params })`. It sends DELETE /v1/organizations/plugins/{plugin_id} and returns a `BetaDeletedPlugin`.

```ts
const marketplaces = client.beta.organization.pluginMarketplaces;

const report = await marketplaces.validateRepository({ ...params });
```